**Which models accept `system.message` events in Managed Agents?**

*We run agents on several Claude models. Where can I use this event? I'm guessing every Sonnet from 5 onward is fine.*

That guess is wrong for Claude Sonnet 5, which does not support it. In Claude Managed Agents (beta), a `system.message` event appends system-level context for the current turn and later ones, and it works on these models:

- Claude Fable 5.2, Claude Fable 5.1 and Claude Fable 5
- Claude Mythos 5.2, Claude Mythos 5.1 and Claude Mythos 5
- Claude Opus 4.8 and later
- Claude Sonnet 5.5 and later
- Claude Haiku 5.5

Sonnet support therefore begins at Claude Sonnet 5.5. The check is made against the agent's primary model only.